**Planning for Claude Opus 5.6 in a desktop automation project**

Suppose a team automates a desktop application with Claude Opus 4.8 and the beta tool version `computer_20251124`. That pairing is supported, so the code can be left alone for now. The picture changes once the team decides to adopt Claude Opus 5.6, because that model does not accept the older version. Before switching, the team has to upgrade to `computer_toolset_20260801`, the computer use toolset, and ship all ten migration changes at once. A project still on the beta `computer_20250124` version follows those same ten steps when its next model requires the toolset.